Imagine a Claude API request with two faults: a timestamp in the system prompt and an edited message in the history. The response mentions only the system prompt, since a history change is reported only when model, system and tools all match. Once the timestamp is removed, the edited message can surface on a later comparison. Cache diagnostics works this way in general: `cache_miss_reason` holds the earliest divergence only, so that one is fixed first and later ones might be hidden behind it.